# Design note: configuring Claude Code on a new developer machine

This note covers three configuration areas for a team whose developers reach Claude through either Amazon Bedrock or Google Cloud's Agent Platform.

## Provider wizards

Claude Code includes one interactive wizard per provider.

| | `/setup-bedrock` | `/setup-vertex` |
|---|---|---|
| Provider | Amazon Bedrock | Google Cloud's Agent Platform |
| Configures | Authentication, region, model pins | Authentication, project, region, model pins |
| Hidden from the menu until | `CLAUDE_CODE_USE_BEDROCK=1` is set | `CLAUDE_CODE_USE_VERTEX=1` is set |

Only the Google Cloud wizard configures a project. Because neither command is listed before its variable is set, our onboarding steps spell out both names so that developers can type them in full. Someone using either provider for the first time has a second route, since both wizards are reachable from the login screen.

## Sandbox mode

`/sandbox` toggles sandbox mode. It is offered on supported platforms only, so the onboarding steps treat it as conditional.

## Skill visibility

Developers manage their own list with `/skills`, which displays the available skills. Typed text narrows the list by name, description, or source, and the `t` key orders it by token count. Pressing `Space` or `Enter` cycles a skill's visibility to Claude and the `/` menu, and `Esc` saves and closes.

That control has limits that our help text should state. A skill cannot be cycled if it has a `skillOverrides` entry in managed settings or the `--settings` flag. The same is true of plugin skills and of any skill with `disable-model-invocation: true` in its frontmatter.